`aws-external-anthropic:UpdateVault` is the AWS IAM action behind all four credential write routes on Claude Platform on AWS:

```text
POST   /v1/vaults/{id}/credentials
POST   /v1/vaults/{id}/credentials/{id}
POST   /v1/vaults/{id}/credentials/{id}/archive
DELETE /v1/vaults/{id}/credentials/{id}
```

These create, update, archive and delete an individual credential. Because the action name begins with `Update`, denying `Create*`, `Delete*` or `Archive*` does not stop them. Closing every write route under `/v1/vaults` requires a deny on `CreateVault`, `UpdateVault`, `ArchiveVault` and `DeleteVault`.